"Hold steady" is a heading in the retail boutique example brief that accompanies the content-strategy skill of Anthropic's Small Business plugin. It holds a solid, mid-ranking product category. In the sample vintage clothing shop, that category is high-waisted denim, which ranks third with 14% of revenue. The advice given for it is short: "Maintain weekly rotation in feed; don't over-index." Denim therefore keeps its regular place in the shop's posts without getting a disproportionate share of them.